Preparing for a call, checking where a deal stands and reviewing how a team is performing are tasks that draw on customer relationship management (CRM) data. For people whose records are in Nutshell, linking that account to Claude makes it possible to put questions about the pipeline, find contacts, follow leads and bring up sales insights. That description comes from the Claude marketplace listing called Nutshell CRM.